**Q: How do Access Transparency and customer-managed keys connect on Claude Platform? I can't tell whether one depends on the other.**

Access Transparency, the record of Anthropic personnel viewing your covered content, does not require customer-managed encryption keys (CMEK). The link runs the other way: attaching a customer-managed key can turn Access Transparency on. With CMEK in place, there is one more interaction. In the rare case that Anthropic preserves specific content for a safety reason, that content is re-encrypted outside your key, and a separate `cmek_preserve` event is emitted on the same Compliance API Activity Feed that carries `anthropic_access` events. The two event types have the same fields, so one parser handles both. All other retained content stays under your key.